Gustav spent months building the test suite for his museum's visitor question assistant. Some of his choices look odd from outside, such as a handful of nearly identical questions that he kept on purpose. He worries that an automated review will come back as a list of verdicts declaring his work wrong.

The audit guide of Anthropic's eval-audit-and-sweep skill, in the anthropics/cwc-workshops repository, separates how checks are written from how results are delivered. The checks on an eval, a suite of scored tasks for a model, are declarative instructions to Claude. The report to the human, covered in the guide's final part, "Reporting findings to the user," should instead be framed as observations and suggestions. The guide's reason is that the eval's author almost always has context that justifies choices an outsider would flag, as Gustav does with his repeated questions.